**`has_more` and `next_page`**

`has_more` and `next_page` control pagination of the legacy Claude Enterprise endpoint `GET /v1/organizations/analytics/user_cost_report` (Get Per-User Cost). `has_more` is a boolean that says whether another page is available. `next_page` is an opaque cursor, null when `has_more` is false. When `has_more` is true, send the cursor as the `page` parameter and keep every other parameter unchanged. Below, `$NEXT_PAGE` holds the cursor from the previous response.

```bash
curl -G https://api.anthropic.com/v1/organizations/analytics/user_cost_report \
    -H 'anthropic-version: 2026-10-21' \
    -H "Authorization: Bearer $ANTHROPIC_API_KEY" \
    -d 'starting_at=2026-09-01T00:00:00Z' \
    --data-urlencode "page=$NEXT_PAGE"
```